To learn whether retries got their discount, the author of a home-brewing advice bot compares token counts between the refused Claude call and the second attempt. The arithmetic is fragile, and he would prefer a yes-or-no signal for his metrics.

The retry response already carries one. Fallback credit, a Messages API beta enabled with `fallback-credit-2026-07-01`, reports its outcome inside `usage` in this shape: `"fallback_credit": { "status": { "type": "redeemed" } }`. Code can test `usage.fallback_credit.status.type` for the value `redeemed`. In Python, with the retry's JSON body parsed into a dictionary named `body`:

```python
credit = body["usage"].get("fallback_credit")
applied = bool(credit) and credit["status"]["type"] == "redeemed"
```

Read this field on the retry, the request that sent `fallback_credit_token`. A `redeemed` status means the credited tokens moved from `cache_creation_input_tokens` to `cache_read_input_tokens`, so the cached conversation wasn't paid for twice at the write price.